Wanting to run uploaded CAD files through a format scanner, a developer at a boat builder searches each screened conversation for the original file data and finds only text.

Her server receives Inference hooks prompt frames, which Anthropic sends to Claude Enterprise organizations' AI security servers before inference starts. The transcript in `messages` is the conversation up to the current model call: message text, tool calls and their results, extracted attachment text, and prior turns. Four things never appear in it: system prompts, tool definitions, Claude's hidden reasoning, and raw file bytes.

Only a file frame can hold a file's bytes. Anthropic sends one for a file that a file check covers, before the file is stored, in organizations that have **Check files** on. The scanner belongs in the branch where the top-level `type` is `"file"`.